**Once Claude Code is behind a gateway, does the gateway pick the model for everyone? I'd like contractors limited to a shorter list.**

Model choice is configured separately from the gateway, whose job is routing model API requests. The model that answers is selected in Claude Code with the `/model` command or with model environment variables. You can still restrict the options if you run Claude apps gateway, Anthropic's self-hosted gateway included in the `claude` binary. It supports an `availableModels` allowlist per group, which bounds what members of that group can choose. For your case, give the contractors' identity provider group its own `availableModels` list.